**Q: New to the TypeScript Agent SDK. What kinds of permission changes can I describe, and is there one type for all of them?**

One type covers them: `PermissionUpdate`, a union of six operations for updating permissions. The `type` field picks the operation. Three act on rules (`addRules`, `replaceRules`, `removeRules`), one sets the permission mode (`setMode`), and two act on directories (`addDirectories`, `removeDirectories`).

All six variants include a `destination` field of type `PermissionUpdateDestination`, which names where the update goes. This example adds a directory for the current session only:

```typescript
const update: PermissionUpdate = {
  type: "addDirectories",
  directories: ["/path/to/dir"],
  destination: "session",
};
```

Leaving `destination` out doesn't match the type for any of the variants.